# What happens to running work in Claude Code 2.1.286

A Claude Code session often has work in flight: a shell command, a subagent's task, a background agent, or a server started in a git worktree. Version 2.1.286 (September 30, 2026) changed four rules about when that work continues and when it ends.

**Send now.** The send-now key is ctrl+enter. Before this release, pressing it ended a shell command that belonged to a skill. The release changed it to move that command to the background. In a subagent's view, send now also began moving the subagent's running command to the background, so the message you typed is read right away.

**Stop and Escape in VS Code.** The Claude Code VS Code extension changed both controls to end only the current turn. Background agents keep running afterward, and you stop them one by one from the extension's agent map.

**The `--bare` flag.** This flag went in the other direction. The release changed `--bare` to start no background tasks, and a shell command that reaches its timeout under `--bare` stops where it previously moved to the background. The same change limited `--bare` to the MCP servers named on the command line and stopped it from sending system reminders to the model.

**Leaving a worktree.** The `/exit` command has a Remove worktree option. The release reordered it to run after Claude Code stops the servers and shells that it started in that worktree. On Windows, those processes could keep the folder from being deleted.

To see whether an installation includes these changes, check its version:

```bash
claude --version
```